**Q: My Zoom API list call only gives back part of the results. What's the right way to get the rest?**

Use `next_page_token`. The Quick Reference of `build-zoom-rest-api-app`, the Zoom REST API reference skill in the partner-built Zoom plugin in the anthropics/knowledge-work-plugins repository, answers "How do I paginate results?" with exactly that advice, and it links to the skill's Common Issues guide at `troubleshooting/common-issues.md`. Pagination means fetching a long result set one page at a time. The same skill warns against the older `page_number` approach, which it describes as legacy and being phased out, and calls `next_page_token` the recommended approach.